**Team Briefing: What Java LSP (Eclipse JDT.LS) Needs and What It Adds**

This briefing covers the Java LSP (Eclipse JDT.LS) plugin for Claude Code, which works through the Eclipse JDT Language Server, a program that analyzes Java code. The details come from the plugin's Claude marketplace listing.

**Prerequisites.** Two things have to be present on the machine. The first is a JDK (Java Development Kit) at Java 17+. The second is the `jdtls` binary, and the way to obtain it depends on the operating system. Users on macOS install it through Homebrew with `brew install jdtls`, and Linux users install it through their package manager.

**Refactoring.** For restructuring existing code, the listing credits the plugin with import organization, code actions, quick fixes, and source refactoring. Import organization deals with the import statements in Java files.

**Annotations and libraries.** Two further inclusions matter for projects that go beyond plain, self-contained code. Annotation processing, the compile-time handling of Java annotations, is supported. Source resolution for external libraries is automatic.

**Summary for planning.** A developer who wants these refactoring, annotation, and library features needs both prerequisites: a Java 17+ JDK and the `jdtls` binary. The listing gives installation routes for the binary on macOS and Linux.